**The `/past_meetings/{meetingId}` prefix**

`/past_meetings/{meetingId}` is where the Zoom Meetings API keeps data about finished meetings. The bare path returns past meeting details, and four sub-paths return past instances, participants, Q&A and poll results. Every one of these five operations is a `GET`, as listed in the Zoom plugin's Meetings inventory in anthropics/knowledge-work-plugins.

```
GET /past_meetings/{meetingId}                pastMeetingDetails
GET /past_meetings/{meetingId}/instances      pastMeetings
GET /past_meetings/{meetingId}/participants   pastMeetingParticipants
GET /past_meetings/{meetingId}/qa             listPastMeetingQA
GET /past_meetings/{meetingId}/polls          listPastMeetingPolls
```